# Explaining a Fallback Charge to Finance: Claude API Fast Mode

A finance partner looking at Claude API spend may ask why a request that one model declined was billed at fast speed on a different model. The cause is server-side fallback, in which the API passes a refused request to another model within the same call. Each try on another model is an attempt, and each model in the fallback list is an entry.

**Why was the fallback attempt billed as fast?** An attempt inherits speed from the request unless its entry says otherwise. When the request carried `speed: "fast"` and you have fast mode on the fallback model, the attempt runs fast and is billed that way. In every other case it runs at standard speed, and that includes the case where the fallback model's fast mode rate limit has been reached.

**Can engineering stop it?** Yes, by putting a `speed` on the entry, since that value overrides what the request would pass along. The team has to list its fallback models by name to do so. A service that sends `fallbacks: "default"` gives no entry a way to set `speed`.

**Why does rate-limit consumption look higher than the number of calls?** One reason is double counting. An attempt refused at fast speed that then runs at standard speed uses two requests of that model's requests-per-minute limit.

**How can we check what ran?** The response field `usage.speed` reports it. Streamed responses are the exception to watch: the field holds whatever the first event said, and when a fallback model takes over later in the stream, its speed does not appear in any field.